`thinking: {"type": "disabled"}` is the Claude API setting that turns thinking off on models that accept it, and Claude Mythos Preview is not one of them. Sending it to Claude Mythos Preview returns a 400 `invalid_request_error` with this message:

```text
"thinking.type.disabled" is not supported for this model. Thinking defaults to adaptive mode when not specified; use "thinking.type.enabled" with "budget_tokens" for extended thinking.
```

Claude Mythos Preview always thinks, so leave out `thinking` and lower effort.